**Q: My understanding is that live text from a Zoom meeting always requires a third-party speech-to-text vendor. Does the Zoom plugin's AI Integration guide say the same?**

It doesn't. An outside vendor is only one of two options. The AI Integration guide in the Zoom plugin, in the partner-built folder of Anthropic's knowledge-work-plugins repository, describes a real-time transcription pipeline that can be built either way.

Option 1 uses Zoom's built-in transcript, delivered through RTMS, the route the guide uses for real-time media access. Option 2 takes the audio from RTMS and sends it to an external speech-to-text (STT) service, with Whisper and Deepgram named as examples. Both options rely on RTMS; they differ in whether Zoom or the external service produces the text.